Before a wide rollout of Claude for Microsoft 365, which Claude for Government has in early access, an administrator may want proof that the Office add-in works on a representative device. Starting with a limited audience gives that check: **Just me** assigns it to the administrator alone, and **Specific users/groups** can cover a small group. The remaining option is **Everyone**. All three appear in the Microsoft 365 admin center on the **Configure add-in** page.